An `agents` directory in Claude Code holds subagent files, but not every file in it loads as a subagent. In a project, user or managed `agents` directory, or one under a directory added with `--add-dir`, Claude Code treats a file as documentation and skips it in two cases. One is frontmatter with no `name`. The other is an opening `---` that isn't the file's first line, which Claude Code reads as having no frontmatter.

```yaml
---
description: Reviews code for quality and best practices
---
```

A file with this frontmatter is skipped because it lacks `name`.